**Managing several social accounts through Claude after connecting once**

A person who runs more than one social media account may want Claude to work with all of them. One connection is enough for that, according to a scheduler listed on Claude's marketplace: after the user connects a single time, Claude can manage every social media account held in that user's workspace. The workspace in question belongs to Typefully, and the claim comes from the Typefully - Social Media Scheduler listing.